# Decision Guide: Official, Experimental or Unofficial MCP Extension?

Start by checking that the idea is an extension at all. SEP-2133, the Model Context Protocol (MCP) proposal created on 2025-01-21, described an extension as an optional addition to the specification whose capabilities go beyond the core protocol. A self-contained feature like authentication qualifies as modular, industry-specific logic as specialized, and a feature incubating for potential core inclusion as experimental.

The next question is who maintains it and what recognition it has.

| Situation | Category | Standing |
| - | - | - |
| You want something that MCP maintainers develop, maintain and recommend | Official | Lives in the MCP GitHub organization and uses the `io.modelcontextprotocol` vendor prefix |
| A Working Group or Interest Group wants to prototype and collaborate before formal acceptance | Experimental | Maintained within the MCP organization, but not yet officially accepted |
| Developers outside the MCP organization want to introduce and govern it | Unofficial | Not recognized by MCP governance |

Official extensions are found at https://github.com/modelcontextprotocol/. Their identifiers begin with the official vendor prefix, the part before the slash, as in `io.modelcontextprotocol/oauth-client-credentials`.

Location in the MCP organization does not by itself make an extension official, because experimental extensions are maintained there too as an incubation pathway.

The unofficial route leaves governance with the outside developers. SEP-2133 defined only official and experimental extensions and noted that externally maintained ones would likely arrive at a later stage. Since that proposal is a finalized historical record, the current MCP specification and its changelog decide what applies today.